**Q: Path for Claude Code's managed-settings.json? Mixed fleet: Mac, Linux, Windows.**

When IT deploys Claude Code managed settings to devices as a file (endpoint-managed delivery), the location depends on the operating system:

| OS | Path |
|---|---|
| macOS | `/Library/Application Support/ClaudeCode/managed-settings.json` |
| Linux | `/etc/claude-code/managed-settings.json` |
| Windows | `C:\Program Files\ClaudeCode\managed-settings.json` |

The directory name is `ClaudeCode` on macOS and Windows but `claude-code` on Linux. Lock the file down with OS-level permissions so end users can't edit it. Also note that it is ignored entirely if your organization's server-managed settings deliver any keys.